**I lined up a shape with the edge of a text box and the words still look shifted against it. Does the pptx skill in anthropics/skills explain this?**

It does: text boxes have padding, so the edge of the text is not the edge of the box. Anthropic's pptx skill lists forgetting that padding among the common mistakes Claude should avoid when building slides.

Two remedies are given for aligning lines or shapes with text edges. One is to remove the padding by setting this on the text box:

```
margin: 0
```

The other is to leave the text box as it is and offset the shape to account for the padding.